The contacts skill in Recruiter BFF, a job search plugin listed in the Claude marketplace, helps the user find and use the people who can help their search. It takes the user's LinkedIn connections export and matches it to the companies the user is pursuing. For each person, the skill picks one next move.